# Timeline: Step 5 of k12-lesson-plan-creation, from Go-Ahead to Revision

This sequence follows the Output step of `k12-lesson-plan-creation`, the Claude for Teachers skill that builds new lessons. Step 5 begins immediately when the teacher chooses the full packet, or in the turn when a draft is approved.

**First, 5a.** Claude reads the skill's references and writes the common JSON, a file called `lesson.json` from which the documents are made.

**Same turn, 5b.** Every document is made.

**End of the turn, 5c.** Each output turn finishes with exactly one closing message. Its three elements come in this order:

1. An offer to print classroom equipment, where that applies.
2. A question about whether the teacher is satisfied with every artifact produced.
3. Between three and four specific iteration options.

The first element depends on the Materials list. It appears, in bold and at the top, when that list names something the classroom has and paper can stand in for, such as dice, coins, blocks or a hundred chart, and it proposes a printable set. Anything whose content the lesson wrote, like a source excerpt, word cards or a sorting mat with the lesson's categories, already ships with the package.

**When the teacher asks for a change, 5d.** The revision rules keep every document in sync. Targeted edits go into `lesson.json` before anywhere else. If the change touches content registered in `shared` (the exit ticket, vocabulary, look-fors, a problem, a source or the context's numbers), it is made there a single time, and all documents that pull that content follow identically.